With several installs of one Claude Enterprise MCP tunnel stack to stop and clear of credentials, treat each separately, using the cluster context, name and directory that belong to it. On Docker Compose, the place to run commands is that install's deployment directory. On Helm, the commands are written for `values.yaml` and a default name. An install that was named differently needs its own name in every step and command, including those on linked pages, wherever the default `mcp-tunnel` appears.